**Which Claude API feature suits "run this tool once per item in a list"? Ordinary tool use goes back to the model for every item.**

Use programmatic tool calling with its batch-processing-with-loops pattern. Claude writes one script that runs in a code execution container and calls your tool for each item, for instance one revenue query per sales region. Model round trips fall from N, one per item, to 1. Your client still executes the calls: the code pauses, you return `tool_result` blocks, and it resumes. To set it up, include the code execution tool at version `code_execution_20260120` or later and add `"allowed_callers": ["code_execution_20260120"]` to your tool. Supported models include `claude-opus-5-6` and `claude-sonnet-5-6`, while Claude Haiku 4.5 accepts the tool version without supporting programmatic tool calling.